Before a batch of newsletter drafts, Jun's shell script tries to confirm that it can reach Claude. His home-made gate looks like this, where `draft_newsletters.sh` is his own script:

```bash
# Unreliable gate
ant auth status && ./draft_newsletters.sh
```

This uses the wrong signal. In the `ant` CLI, Anthropic's command-line tool for the Claude API, `ant auth status` is a report. It doesn't perform a health check, so scripts shouldn't branch on its exit status. Jun should remove the `&&` dependency.

The command is still useful for diagnosis. It prints the selected credential source, the active profile, the workspace the active token is scoped to, and the configuration directory paths. When a run picks an unexpected credential or workspace, Jun can read the rows marked `(active)` to see which ones won.